List Review Notices, in the beta Compliance API on the Claude platform, returns Anthropic's notices to the organizations that the API key can reach. The default order is newest first. Each notice has a `case_ids` field, and the endpoint includes a notice only when the API key is able to read every case listed there.

```
GET /v1/compliance/review/notices
```